**Briefing: Anthropic's webinar on nonprofit work after chat**

*What it is.* "Claude for Nonprofits: Moving Your Workflow Beyond Chat" is an Anthropic webinar that can be watched on demand. It was presented as a live, hands-on session, with Melissa Heinz of Beneficial Deployments at Anthropic as the featured speaker. Its subject is what comes after chatting with Claude, namely Projects, Skills and Connectors, shown on real nonprofit workflows so that viewers can see what changes at each step.

*The problem it describes.* The webinar grants that chat is the fastest way to get something useful out of Claude. It adds that chat is also where most nonprofit teams stop, and it names three consequences:

- Every conversation starts from zero.
- The output depends on whoever is writing the prompt.
- The techniques that a team's best people figure out never reach the rest of the team.

*The claim it makes.* According to the webinar, the nonprofit teams getting outsized value from Claude have moved at least one workflow past chat. The threshold in that claim is a single workflow, such as grant writing or donor data analysis, the two that the session demonstrates.

*What it sets out to explain.* One of the stated learning goals is why work in chat doesn't compound, and what changes the moment a team adds a Project, a Skill or a Connector. Each of these is presented as a step on what the webinar calls a ladder, with chat as the starting point.